# Worked example: comparing two groups with Claude Science

Lena has a data file with measurements from a treated group and a control group. She uses Claude Science, the research plugins and interactive viewers in Claude, and she has added **Claude Science: Research and analysis**. That set serves any research field, with skills for analyzing data, checking papers, and making figures, and an analysis can't run without it.

She starts a new chat and attaches the file. Had her data been a whole folder, she would have opened the Claude desktop app, selected **+** in the message box, and then selected **Add folder**.

Two methods bring Claude Science into the chat: selecting **Science** in the message box's **+** menu, or naming it in the message. Lena names it:

```text
Use Claude Science to test whether the treated and control groups in this
file differ. Tell me which test you'd use and why before you run it, then
make a figure.
```

In her chat, Claude asks before running code, so she reads the code and approves it. The permission setting in her message box is **Manual**. Switching it to **Auto** would make Claude ask less often.

Results of an analysis arrive in the chat as figures, tables, and other files. Lena opens the figure, clicks an axis label that she wants changed, and writes a comment for Claude. Tables accept comments in the same way.

She then leaves for the afternoon. Data loaded in memory may be cleared while a chat sits idle, and Claude can load it again when she continues.